After the Claude desktop app was updated across a university department, a graduate student can no longer open an SSH session on her compute node. The node is on the administrator's approved list, but she reaches it by way of an intermediate gateway machine.

That gateway is a jump host, and it matters for `sshHostAllowlist`, the managed setting that limits where Desktop SSH sessions can connect. With Claude Desktop v3.1623.0 or later, a session's jump hosts have to match a pattern in the list too. Approving the final destination alone is not enough on those versions.

Since the key is managed-only, the administrator makes the fix by listing both the destinations and the jump host:

```json
{
  "sshHostAllowlist": ["*.devboxes.example.com", "bastion.example.com"]
}
```

Here the wildcard covers the destination machines, and `bastion.example.com` is the jump host, matched exactly.